During a gradual rollout, a beekeeping advice service runs two backend versions side by side. Chats that start on the old version and land on the new one fail with a 400 error coded `thread_fingerprint_mismatch`.

That code comes from message threads, a Claude API beta that holds a conversation server-side between turns. It means a fixed field arrived with a value different from the one on the thread's create request. The error message names the fields that differ, so it shows what the new version changed.

The fixed fields are `model`, `tool_choice`, `thinking`, `mcp_servers` (apart from each server's authorization token), `context_management`, `output_config`, the `skills` in `container`, the top-level `cache_control`, and the set of betas in the `anthropic-beta` header.

The service can store each chat's original values and reuse them. To adopt the new values, it sends the full conversation in a fresh `"thread": {"type": "create"}` request.